At a ski resort, a staff assistant was asked for both a snow forecast and a lift queue simulation. Claude reported the forecast and stopped talking while the simulation was still going, and the developer filed it as a bug: the agent seemed to have abandoned the second job.

Nothing was abandoned. Both calls used async tools on the Claude API, meaning that each slow custom tool call got an immediate running result, with the output to follow as a late result. Claude can end its turn while such a call runs, for example to report on one call while another continues, or to answer the user. That is an ordinary step in the conversation, and the work isn't over.

Claude didn't call the wait tool in that response, so no wait call needs an answer. The application simply waits until a running call, here the simulation, has a result to send.